**Q: We don't keep any app state in MCP sessions, but we do stamp the session ID on our logs and traces and use it for rate-limit buckets. What do we use once sessions are gone?**

You need a different scoping mechanism. SEP-2567 (created 2026-03-11), which removes sessions and `Mcp-Session-Id` from the Model Context Protocol, names two typical replacements: the authenticated principal (the bearer token subject or the API key) or a request-level correlation ID.

Session-ID correlation was already inconsistent across clients. With clients that scope a session to each tool call, every event landed in its own bucket. With clients that don't resume sessions, the correlation broke at every restart.